**Are Slack Connect channels handled differently by Claude Tag when someone invites Claude in?**

In one case, yes. Ordinarily, adding Claude to a channel in Slack doesn't set the channel up where Claude is off. A Slack Connect channel, meaning one shared with another organization, is the exception: if Claude can't confirm that a full member of your organization added it, the channel can be set up even though Claude is off there.

Read-only mode, which refuses certain manual changes in claude.ai and Slack, doesn't prevent this. The channel ends up storing `restrict` as its guest policy and appears in the channel list of the Claude Tag API, which is in beta for Claude Enterprise organizations only.